"Sort the playlist by newest" could mean release date or the date a track was added. A developer of a party jukebox app gave that task to an agent on Claude Fable 5.1 and got a settings toggle supporting both, which doubled the review.

One sentence of Anthropic's scope prompt for Claude Fable 5.1, an instruction for keeping changes to what the task asks, addresses ambiguity:

```text
Where the task is ambiguous, implement the reading its wording and the surrounding code most directly support, state that assumption in your summary, and don't build for the other readings as well.
```

It asks for three things. The model chooses one interpretation, using the task's wording and the nearby code as evidence. It records that choice in its summary. It leaves the alternatives unbuilt. If the playlist code only stores the date a track was added, the instruction points to sorting by that date, and the developer can see the assumption and correct it.